A developer at a company selling warehouse robotics software is writing the internal description of a new job that verifies Claude Platform access events. His draft calls the verified record "certified," because signed cryptographic proofs sound like a formal attestation.

That word should come out. The job uses the Access Transparency transparency log, a beta Compliance API feature that lets an organization check that committed Access Transparency events were not later removed or altered. Anthropic provides the log for the customer's information. It has not been designed or certified to meet any security, privacy, or regulatory requirement, and deciding whether it fits an organization's own obligations is the customer's responsibility. An accurate description says what the job does: it checks signed checkpoints and Merkle proofs to detect changes to events after they were committed to the log.